"Inspect all connections" is the choice to make for a Claude Enterprise MCP tunnel only if you trust your TLS-intercepting forward proxy with both the setup token and the connect token. Don't use it otherwise. The forward proxy needs WebSocket settings under this choice. After the tunnel client's image trusts the forward proxy's certificate authority (CA), the proxy can send its own requests to your MCP servers, so require OAuth on each server.